**While preparing for Enterprise Frontier Safeguards I hit the PHI question for our existing org. We have a BAA and Legacy ZDR. Can I answer No and sort it out later?**

Don't answer **No**. With a Business Associate Agreement (BAA) and Legacy Zero Data Retention (ZDR), your current organization might already hold protected health information (PHI). It should stay free of the no-PHI record, which is Anthropic's record that an organization doesn't process PHI. Avoid three actions:

- Answering **No** to that organization's PHI question.
- Linking it from another organization.
- Requesting the record for it.

Fixing this later is hard, as only Anthropic support can remove the record. Run Enterprise Frontier Safeguards (in beta) in a new Claude Platform organization instead.